**Worked example: reading the time ranges in Claude's entity profiles**

In the Claude Cookbook guide "Knowledge graph construction with Claude" (March 23, 2026), `claude-sonnet-5-5` wrote profiles for three nodes of an Apollo program graph. These were the hub nodes, meaning the top three by degree: Apollo 11 (12), Apollo program (11) and John F. Kennedy Space Center (9). No other node was summarized. Each result was saved with `G.nodes[node]["profile"] = profile.model_dump()`, where `G` is the NetworkX graph.

Every profile follows a Pydantic model named `EntityProfile`, with the fields `summary: str`, `key_facts: list[str]` and `time_range: TimeRange`. The nested `TimeRange` has two string fields. `start` is annotated as YYYY, YYYY-MM or "unknown", and `end` as YYYY, YYYY-MM or "ongoing". The sample run produced these ranges:

| Entity | Time range |
|---|---|
| Apollo 11 | 1969 – 1969 |
| Apollo program | 1960 – unknown |
| John F. Kennedy Space Center | 1968 – ongoing |

The Apollo program row shows the grounding instruction at work. The prompt ends with "Do not invent facts not supported by the excerpts", and it permits "unknown" or "ongoing" where appropriate. The excerpts gave 1960 as the year the program was conceived, so that became the start. For the end, `claude-sonnet-5-5` returned "unknown" and wrote in the summary: "The sources do not state an exact end date for the program."

Kennedy Space Center received the other placeholder. Its profile says the center has been NASA's primary launch center since 1968, and the range is left open with "ongoing".

Since "unknown" appeared in an `end` field here, code that consumes these profiles should not assume that each placeholder stays in the field whose annotation mentions it.